Verifying AI-generated claims through citations from reliable sources, connecting to data repositories such as codebases or CRMs, and iterating with colleagues on AI-generated documents or projects were collaboration features still to come as of May 1, 2024. Anthropic said on that date that it would release them in the coming weeks. The commitment appeared in Anthropic's announcement of the Claude Team plan.